A machine configured to use a corporate npm registry can break installation of the Minecraft bot's packages in the Agent Battle workshop. The workaround is to go into the `bot` directory, delete `node_modules` and `package-lock.json`, run `npm install --registry=https://registry.npmjs.org`, and then re-run `./setup.sh`. Anthropic's `/cwc-setup` playbook (anthropics/cwc-workshops) gives this remedy, naming the corporate registry as the probable cause, for the setup error `npm install (bot) failed`.